**"The evolution of agentic surfaces: building with Claude Managed Agents": authorship**

"The evolution of agentic surfaces: building with Claude Managed Agents" is an article published on claude.com. It covers how Anthropic's agentic building blocks evolved, why the company built Claude Managed Agents, and how teams use the product in production. Gagan Bhat and Isabella He wrote it. Both are credited as Members of Technical Staff on Anthropic's Applied AI team, which describes itself as working at the intersection of product, research and the customers building on Claude.